**`get_daily_usage`: the last N days from the Messages Usage API (Python)**

`get_daily_usage`, a Python function in the Claude Cookbook, fetches the last N days of Claude API token usage from the Messages Usage API. It sets `ending_at` to the start of the current UTC day, `starting_at` to N days earlier, `bucket_width` to `"1d"` and `limit` to N. Its `client` argument is the cookbook's `AnthropicAdminAPI` wrapper, which sends authenticated GET requests.

```python
def get_daily_usage(client, days_back=7):
    end_time = datetime.combine(datetime.utcnow(), time.min)
    start_time = end_time - timedelta(days=days_back)
    params = {
        "starting_at": start_time.strftime("%Y-%m-%dT%H:%M:%SZ"),
        "ending_at": end_time.strftime("%Y-%m-%dT%H:%M:%SZ"),
        "bucket_width": "1d",
        "limit": days_back,
    }
    return client._make_request("usage_report/messages", params)
```